Each night a scheduler at a translation agency should kick off a terminology check across 300 localized help articles. The backend developer has searched the SDK for a method that launches such a multi-agent job directly and has found none.

None exists. With dynamic workflows in Claude Managed Agents (beta), no API call starts a run, meaning one execution of a workflow spread across many agents. The client describes the work in a `user.message`, and the agent then writes the workflow and decides whether to start a run. The scheduler's job is therefore to send a message to a session whose agent has `workflows` enabled. That message may ask for a run outright:

```text
Check these 300 help articles against the glossary. Start a workflow run for this.
```

The agent's system prompt should also carry a line saying which tasks call for a run.